While writing a test fixture for a dog-walking scheduler, an engineer has to record the expected settings of one calendar action. He guesses that giving the action its own entry replaces the shared settings wholesale, which would reset the fields he left out.

The MCP connector (beta, Messages API), which links Claude to remote Model Context Protocol servers, merges an `mcp_toolset` one field at a time instead. This is the scheduler's toolset:

```json
{
  "type": "mcp_toolset",
  "mcp_server_name": "google-calendar-mcp",
  "default_config": {"defer_loading": true},
  "configs": {
    "search_events": {"enabled": false}
  }
}
```

For `search_events`, `enabled: false` comes from `configs`. Its entry is silent on `defer_loading`, so `true` is inherited from `default_config`. Every other tool takes `enabled: true` from the system default and `defer_loading: true` from `default_config`. A deferred tool's description is not sent to the model initially, an option used with the tool search tool.